When a job needs more than the 128K output tokens that Claude Sonnet 4.6 allows on the synchronous Messages API, the Message Batches API offers up to 300K output tokens as a beta capability. Claude Opus 5.5, Opus 5, Opus 4.8, Opus 4.7, Opus 4.6, Sonnet 5.5, Sonnet 5 and Haiku 5.5 support the larger batch limit too. The beta header that enables it is `output-300k-2026-03-24`.